To share one customer-managed encryption key (CMEK) among all workspaces in your AWS account on Claude Platform on AWS, reduce the encrypt and decrypt statement's condition to this, with your hosting account's ID filled in:

```json
"Condition": {
  "ArnLike": {
    "aws:SourceArn": "arn:aws:aws-external-anthropic:*:<AWS_ACCOUNT_ID>:workspace/*"
  }
}
```

The sample KMS key policy is narrower, allowing encryption and decryption only for chosen workspaces. It does so by listing their compartment IDs under `kms:EncryptionContext:anthropic:compartment_uuid` in a `StringEquals` entry.